**Learning Claude interactively, as of July 2024**

For interactive learning about how to use Claude, two resources were singled out in a reference answer from Anthropic's Claude Cookbook guide "Retrieval augmented generation", published July 2, 2024. The first was the Claude Cookbooks. The second was the Developer Console, noted for its prompt generator tool. General documentation and "More Resources" listings were not counted among the interactive methods in that reference.